A quiet period with no working agents is needed for the tests that follow an upgrade when Keycloak accepts grants from a self-hosted Claude Managed Agents deployment. Editing the mapper URL, the **Custom audience mapping**, or the claim name in the `jwt-claim-enforcer` executor can stop any agent, not just the test agent. Those edits are part of the realm's tests, which an administrator must repeat after any upgrade.